`inference_hooks_circuit_breaker_tripped` is an activity type in the Claude Compliance API feed, `GET /v1/compliance/activities`. With Inference hooks, an organization's endpoint inspects requests and returns an allow or deny answer. This activity records that the organization's Inference hooks circuit breaker tripped automatically: calls to that endpoint crossed a failure threshold, and inspection was suspended to protect live traffic.